**Per-user listing with `user_ids[]`**

`user_ids[]` lists chats created by specific users on the Claude API compliance endpoint `GET /v1/compliance/apps/chats`. A per-user request keeps the default `order_by` of `created_at` and uses either `created_at.*` filters or no time filter.

```http
GET /v1/compliance/apps/chats?user_ids[]={user_id}
```

Update-time options do not fit this mode: `order_by=updated_at` with `user_ids[]` is rejected, and `updated_at.*` filters with `user_ids[]` are deprecated and rejected after 2026-09-22.